**Q: The drawing got revised since we last ran this part. Does that make all our old job actuals useless for quote-build?**

No, the `quote-build` skill in Claude for Manufacturing decides this operation by operation. Actuals carry the revision the job ran to, where the record includes it. If the revision history shows that a drawing revision changed something an operation cuts or holds, the earlier actuals become a cross-check for that operation and are not its basis. Operations the change did not touch keep those actuals at rung 2, the closed-job actuals rung of the skill's hours ladder, labelled with the revision they ran at. One part can therefore have earlier-revision actuals as the basis on some operations and as a cross-check on others.